**I thought double Esc in Claude Code always opened the rewind menu, but it just erased my half-written prompt. Is the text gone?**

Your text is recoverable: press `Up` to bring it back. Outside vim mode, pressing `Esc` twice does one of two things, depending on the prompt input. If the input contains text, Claude Code clears it and saves the draft to history, which is why `Up` recalls it. If the input is empty, the same double press opens the rewind menu, where you can restore or summarize code and conversation from a previous point in the session.

To rewind, then, start from an empty prompt. If you use vim mode in Claude Code, the rewind menu opens from NORMAL mode.